**Q: Is the plan Claude makes for a dynamic workflow hidden from me? And what's the catch?**

The plan is visible. In a Claude Code dynamic workflow, Claude writes a JavaScript orchestration script, and that script is an artifact you can read, save, edit, and re-run. The runtime writes it to a file under your session's directory in `~/.claude/projects/` and includes the path in the `Workflow` tool result, so Python code using the Claude Agent SDK can capture it.

The catch is tokens. A workflow spawns many subagents, which together use substantially more tokens than a single-agent session, and a retry after a failed stage adds to the cost. The feature requires Claude Code v2.1.154 or later, bundled in `claude-agent-sdk` 0.2.90 and up.